**Creating an S3 bucket is only one of four EFS setup steps**

*I made an S3 bucket for Enterprise Frontier Safeguards. I just pick it in a workspace now, right?*

Not yet. Customer-owned storage, the Enterprise Frontier Safeguards (EFS, beta) feature that keeps a workspace's Sealed Safety Data in your own bucket, has four setup steps on Amazon S3 when you use the Claude Console:

1. Update your cloud organization's policies so that select external accounts are allowed access.
2. Create the bucket along with its encryption key.
3. Create the roles that give Anthropic access to the bucket.
4. Connect the bucket in the Claude Console, and test the setup.

Check that steps 1 through 3 are complete, key included, then connect and test. The bucket is ready for a workspace once that test passes.